Someone who keeps business data in a Pigment workspace and wants to work on it through natural language has two kinds of task covered by one Claude marketplace listing. The first is analyzing that data. The second is building planning models, along with custom Pigment models, metrics and boards. The plugin that does both carries the name Pigment.